# Help desk briefing: what users noticed in Claude Desktop v19.56994.1

Claude Desktop v19.56994.1 came out on 2026-12-22. Support staff can use these explanations for four visible changes. The first applied generally, and the other three to third-party (3P) deployments.

A user on Windows 10 whose computer showed a blue screen as Claude opened gets a different startup afterward. That startup makes another blue screen less likely, but it has a cost: the Code tab's terminal and `!` commands don't work when Claude is started that way.

An app crash in the middle of Claude's work no longer ends a local Code session's progress. When the user reopens the session, Claude continues. Two warnings are worth passing on: Claude may repeat the step that was cut off, and it uses the model provider without asking first.

Some users will find their own limits at the organization's model gateway under Settings > Usage, and will see a notice when they come near one. The feature covers people who sign in through the identity provider or a credential helper. If such a user sees no limits, have an admin check that the gateway answers `GET /api/oauth/usage`, which the feature requires.

People who build slide decks and designs will see fewer questions. A task in Manual mode still asks twice, once before making the deck or design and once before saving it for the first time. It no longer asks at each later save. Scheduled tasks can make and save decks and designs without asking at all.